**Teaching Claude your product's workflow in a plugin**

Tool names alone don't say which call comes first, which values to assume, or what the reply should look like. An expense product, for example, may want the category defaulted from the merchant type and a reply containing only the report number and approval status. In a Claude plugin, instructions like these go in a skill. Ship that skill together with the MCP server that provides the tools, so Claude gets both the product's capabilities and the procedure for using them.